# How the Message Batches API works

The Message Batches API on Claude Platform follows three steps:

1. The system creates a Message Batch, a group made from the Messages requests that the developer provides.
2. The batch is processed asynchronously, and each request in it is handled independently.
3. The developer polls for the status of the batch and retrieves the results once processing has ended for all requests.